For a real-estate listing writer, a developer has a shell script that starts a sandbox per agent job. She wants to label each sandbox with its job and wonders which values the script can count on finding.

With self-hosted Claude Managed Agents (beta), `ant beta:worker poll` is the poller: it claims work items and calls the script named by `--on-work`. Four environment variables reach that script from the poller.

Two are passed along from what you set on the worker host: `ANTHROPIC_ENVIRONMENT_ID` and `ANTHROPIC_ENVIRONMENT_KEY`. The other two are set by the poller itself. `ANTHROPIC_SESSION_ID` is the session that the claimed work item represents, and `ANTHROPIC_WORK_ID` is the claimed work item.

Her script can read them directly:

```bash
echo "work $ANTHROPIC_WORK_ID, session $ANTHROPIC_SESSION_ID"
```